**Q: Everything in our cluster goes through Argo CD, never the Helm CLI. Am I stuck without a procedure for swapping the connect token on our Claude Enterprise MCP tunnel?**

No, the Helm procedure is yours. Installs deployed with Argo CD or with `kubectl apply`, Kustomize included, follow the Helm instructions wherever their tool has no instructions of its own.

In practice, pick the Helm path that matches your Secret. If you create the token's Secret yourself, store the new connect token in a new Secret and set its name in `tunnel.connectTokenSecret`. If a secrets tool writes the token, keep the Secret, confirm that it holds the new token, and change `tunnel.tokenVersion` to any new value. Either way, apply the change and wait until no old pod is left and each new pod is Ready.